**How long does the example async loop wait after end_turn?**

*Looking at Anthropic's Python example loop for async tools on the Claude Messages API. Claude ends its turn, tests still running. What happens, and for how long?*

The loop waits as long as 30 minutes for one of the running calls to finish, and then sends the late results to Claude. If that time passes with nothing finished, the loop ends. When Claude ends its turn and no call is running, the loop ends without a wait.

A running call here is one whose latest `tool_result` has `status: "running"`. The 30 minutes is the example program's own limit, since the API measures no timeout. In your loop, choose a limit longer than your slowest tool takes.